Rounding a number for a pitch slide should not materially change it, which means smaller values call for finer precision. Working from that principle, a multiple of 9.69 appears as 9.7x (one decimal), a compound annual growth rate (CAGR) of 16.4% as 16% or 16.5% (whole percent or 0.5%), and a 21.4% market share as 20% (nearest 5%, or else matching the original data). The pitch-deck skill in Anthropic's financial-services repository offers these as typical conventions, to be adapted to the size of the values and the template's style.